**Checking and cancelling Datadog downtimes**

Cancelling a Datadog downtime yields a `204 No Content` response, so curl needs `-w '\n%{http_code}\n'` to print the status code and confirm that the call worked. That tip comes from the datadog-api skill in Anthropic's claude-tag-plugins repository and applies to `DELETE /api/v2/downtime/{id}`; the same path takes GET to fetch and PATCH to update. To find which active downtimes are suppressing one monitor's notifications, call `GET /api/v2/monitor/{monitor_id}/downtime_matches`. For a general list, with optional `current_only` and `include=created_by,monitor` params, use `GET /api/v2/downtime`.